Looking at the tech news data she just downloaded, analyst Mei notices that every article already carries an identifier and a long list of numbers representing its meaning. She wonders whether to keep them. In the Claude Cookbook tutorial "How to build a RAG system using Claude and MongoDB" (March 2024, Python), both columns are removed from the pandas DataFrame `combined_df` before anything is ingested into MongoDB:

```python
combined_df = combined_df.drop(columns=["_id"])
combined_df = combined_df.drop(columns=["embedding"])
```

The `_id` column goes because the later steps of the tutorial don't need it. The `embedding` column, which holds the dataset's original vectors, goes because the notebook creates new embeddings with a VoyageAI embedding model. Mei can call `combined_df.head()` afterwards to see the first rows without those two columns.